Some people want their own copy of their Claude chats, for example ones held with Claude Haiku 4.5 before it left the model selector on Free, Pro, and Max plans on October 29, 2026. The chats remain in the account either way. To keep a copy, a user can export their Claude data, an option that is available at any time.